**I ran `claude --worktree feature-auth` yesterday. What happens if I run that exact command again today? Do I get a duplicate?**

No duplicate is made. In Claude Code, the `--worktree` flag creates a git worktree (a separate working directory with its own files and branch) and starts Claude in it, but only when no worktree with that name exists yet. If `feature-auth` is already there, Claude Code opens the existing one.

```bash
claude --worktree feature-auth
```

Reopening can also be refused. Claude Code may stop with an error that contains `belongs to a different repository` or `is a leftover worktree`. Apart from those errors, passing an existing name takes you back into that worktree, either at its old tip or reset to the default branch under certain conditions.